A museum audio-tour builder has a stop button. A curator presses it seconds after a batch of scripts finishes, the session goes idle with nothing open, and the tool wrongly announces that the tour is ready.

The batch was a workflow run in a Claude Managed Agents (beta) session with dynamic workflows. After a run ends, the agent still has to take a turn on the run's ending notice, and an idle caused by the client's own request does not count as done. The rule depends on whether a run ended since the last idle that counted.

If one did and the request was an interrupt, only an idle that comes after the client's next `user.message` or `user.define_outcome` counts. If one did and the request was something else, the client waits for the next idle. If no run ended in that time, the idle is treated like any other.